**Chapter passage: one design, two model IDs**

Claude Fable 5.2 and Claude Mythos 5.2 have the same capabilities, and they differ in who can call them. Claude Fable 5.2, requested as `claude-fable-5-2`, is open to all customers on the Claude API and is built for demanding reasoning and long-horizon agentic work. Claude Mythos 5.2, requested as `claude-mythos-5-2`, is available to organizations verified through Anthropic's verification programs, of which the Cyber Verification Program is one example.

The two models share their specifications. Each has a context window of 1M tokens, and that figure is the default as well as the maximum, so there is no larger size to opt into. Each has a max output of 128k tokens. Both count text with the tokenizer introduced with Claude Opus 4.7.

Thinking is also common to the pair. Adaptive thinking is always on for Claude Fable 5.2 and Claude Mythos 5.2, and the developer's control over thinking depth is the effort parameter. A model's reasoning is held in thinking blocks, which the client sends back with the rest of the conversation on later turns.

Whether a model can use thinking blocks from earlier turns depends on which model wrote them. A conversation that moves from Claude Fable 5.2 to Claude Mythos 5.2, or the other way, keeps its reasoning, so a verified organization can alternate between the two IDs within one conversation. Reasoning also survives a switch into either model from most other models. Claude Opus 5.6 and Claude Sonnet 5.6 are exceptions: when a conversation arrives at Claude Fable 5.2 or Claude Mythos 5.2 from one of them, the reasoning is dropped.